A freelance designer asks Samir, who maintains her email assistant, which invoice number went into yesterday's one-click reminder and why it felt slow. Samir was planning to add print statements.

The record already exists if the server follows the Actions Specification (v2) of the email-agent demo in the anthropics/claude-agent-sdk-demos repository. Its TypeScript `ActionsManager` class appends one JSON line per executed action to a daily file named `YYYY-MM-DD.jsonl` in `agent/custom_scripts/.logs/actions`:

```typescript
const date = new Date().toISOString().split("T")[0];
const logFile = join(this.logsDir, `${date}.jsonl`);
await appendFile(logFile, JSON.stringify(entry) + "\n");
```

The entry's fields are `timestamp`, `instanceId`, `templateId`, `sessionId`, `params`, `result`, `duration` (in milliseconds) and `error`. Samir finds the invoice number in `params` and the timing in `duration`. The action's full params are stored on disk. If writing the log fails, the failure is only printed with `console.error`, so an execution can lack a log line.